`GET /v1/organizations/plugins`, the list endpoint of the Claude Enterprise Plugins API, responds with a `data` array of plugin objects and a `next_page` cursor such as `page_xK9f2LqT7vNw3pRzBd8sHy`. A plugin object carries `type` (the value `"plugin"`), an `id` starting with `plugin_`, `name`, `display_name` and `description`. Its version fields are `served_version_id`, `served_version_pinned`, `latest_version_id` and `manifest_version`. The remaining fields are `owner`, `marketplace_id`, `created_by`, `organization_installation_preference`, `organization_installation_preference_inherited`, `content_scan`, `components`, `reach`, `created_at` and `updated_at`.